# Decision guide: choosing Compliance API activity types for setup and billing events

The Compliance API endpoint `GET /v1/compliance/activities` accepts an `activity_types[]` filter, which cannot be combined with `exclude_activity_types[]`. Start from the question that you have and pick the type that answers it.

**Did the way invoices are collected change?** Choose `invoice_collection_method_updated`. When its optional `new_collection_method` field is present and not null, it tells you the new method, for example `charge_automatically` or `send_invoice`.

**Has setup of our AWS Marketplace organization finished?** Choose `managed_organization_setup_completed`, which records that setup of a managed (AWS Marketplace) organization was completed.

**Did an admin create a marketplace for the organization?** Choose `marketplace_created`. Its `marketplace_id` field is required and holds the marketplace's tagged ID. Although both descriptions contain the word "marketplace", this activity is about an organization marketplace created by an admin, while `managed_organization_setup_completed` is about an AWS Marketplace organization.

**Was an LTI platform integration set up or changed?** Choose `lti_platform_created` for the creation and `lti_platform_updated` for an update. Both record work that Anthropic staff did on behalf of an organization.

**Are LTI launches happening?** Launches have their own pair of types. `lti_launch_initiated` marks a launch that was initiated, and `lti_launch_success` marks a launch that completed successfully.

A request for the invoice and organization marketplace events together looks like this:

```
GET /v1/compliance/activities?activity_types[]=invoice_collection_method_updated&activity_types[]=marketplace_created
```

A page of results can hold fewer than `limit` activities while `has_more` is `true`, so continue paging until `has_more` is `false`.